A ski resort's developer copies the staffing rosters and trail-report drafts that Claude produces in employee chats into a shared folder. Some downloads fail with 404, and she has been deleting those entries by guesswork.

The Claude Compliance API has a fixed procedure for a 404 on a tool-generated file (`claude_gen_file_...`) or an artifact version (`claude_artifact_version_...`). Look up the chat that the ID came from with Get chat messages, then take the first step that matches:

1. `deleted_at` is populated, or a `claude_chat_deleted` activity names the chat: the content is gone, so remove the ID from the queue.
2. The lookup returns 404: handle it as a chat-not-found case. A retention-policy deletion records no `claude_chat_deleted` activity.
3. The chat isn't deleted: check the ID against the `generated_files` and `artifacts` arrays on its messages.